Not every team that wants Claude Haiku 5.5 builds on AWS or Google Cloud. Five of the model's seven platforms are offerings on those two clouds, which leaves two others. One is the Claude API and the other is Microsoft Foundry. A developer on either of these selects Claude Haiku 5.5 with the same string, `claude-haiku-5-5`, so the model ID does not change between them.